While documenting what each publisher's role can change, the developer of a board-game rules assistant writes "nothing involving encryption keys or telemetry." That note is too strong. The roles run on Claude Platform on AWS, each allowed `aws-external-anthropic:*` on one workspace ARN.

The ARN constraint does filter out the encryption key actions and the account-scoped telemetry destination actions. Two abilities survive it, and both concern the role's own workspace. First, the role can attach an encryption key to that workspace through `UpdateWorkspace`, provided the key is already registered. Second, when the role is given a telemetry destination's ID, it can add its workspace to that destination or remove the workspace from it. The documentation for each publisher's role should list both.